Claude suddenly knows about a new code repository in an e-commerce team's checkout channel. The developer checks: edits are locked, and the set of access packages attached to the channel is unchanged.

The contents changed, not the attachment. A Claude Tag Bundle holds things such as instructions, repositories, plugins, credentials, and domains, and Claude Tag read-only mode doesn't fully lock the access that Bundles give. While the mode is on, an organization owner or a Claude Tag admin can still create a Bundle or change what it holds in claude.ai, and some other people can make limited changes. For a channel's own Bundle, people who can edit that channel can change its contents too.

Each of these allowed changes can affect what Claude can use in a channel. The mode is part of the Claude Tag API, in beta for Claude Enterprise organizations only.